**My MCP App's expand button opens the side panel on my machine, but a colleague's view filled the whole chat area. Is that a bug?**

It's the expected fallback. When a view (a rendered instance of your MCP App's UI in Claude) calls `requestDisplayMode` with `fullscreen` from a click or key handler, Claude opens it in the side panel next to the conversation. Where the side panel can't open, the view opens full screen instead, provided that Claude offers that mode.

A narrow window is one case where the panel can't open, and a browser without `Element.moveBefore` is another, so compare your colleague's window and browser with yours. Claude reports the display mode `fullscreen` in both places.